**The pending-call timeout and when it starts**

The pending-call timeout in programmatic tool calling on the Claude API lasts about 4 minutes. It begins when the code in the code execution container calls your tool, which is earlier than the moment the paused response reaches your client. Your usable window is therefore shorter than the full timeout. If no result arrives in time, the awaited call raises a `TimeoutError` inside the code, at a line such as this Python one:

```python
rows = json.loads(await query_database({'sql': '<sql>'}))
```